"Command not found" is what Ingrid's terminal prints when she types `ant`. She works on a warehouse inventory system, keeps a Go toolchain on her machine, and has just compiled the command-line tool for the Claude API from source. The build finished, yet the shell can't locate the program.

Installing the `ant` CLI from source uses `go install`, which requires Go 1.26.11 or later:

```bash
go install github.com/anthropics/anthropic-cli/v2/cmd/ant@latest
```

This command places the binary in `$(go env GOPATH)/bin`. That directory has to be on `PATH`, the list of folders where the shell looks for programs, and on Ingrid's machine it isn't. She adds it:

```bash
export PATH="$PATH:$(go env GOPATH)/bin"
```

Anyone whose `PATH` already includes that directory can skip the export. With the directory added, her shell finds `ant` and she can sign in.